**Did Claude arrive at Deepgram through a top-down rollout?**

Not at first. Before Deepgram formalized access, engineers at the speech-model company were adopting Claude faster than any official plan accounted for. They began with personal API keys and then moved to Claude Max subscriptions that they paid for out of their own pockets.

Kris Efland, Deepgram's VP of Engineering, saw that as a cost to the company. "If your best people are paying out of pocket to get around your limits, you've already lost more than the license would've cost," he said in Anthropic's case study. Deepgram later formalized engineer access by moving to Claude Enterprise.